A freelance developer named Tobias is finishing an iPad app for a yoga studio. Whenever a student taps the button to enter class, or the instructor tries to open it, the app shows an error too vague to act on.

The app uses the Zoom Meeting SDK on iOS. The "iOS Common Issues" guide in the Zoom plugin, found in Anthropic's `knowledge-work-plugins` repository, names three checks for a join or start that fails with a generic error. First, validate the signature's expiry and its role. Second, confirm the mapping between meeting number and passcode. Third, confirm that the host flow has a valid `ZAK`.

The guide attaches the `ZAK` check to the host flow, so for Tobias it bears on the instructor's path. He also reviews the signature and the number and passcode pairing.